**Q: I'm new to Claude Code, and some lines in the conversation begin with a little ∷ symbol. What does it mean?**

The ∷ mark flags a line as a warning, an error or a notice. Claude Code 2.1.337 changed most warnings, errors and notices in the conversation to start with that mark, so that they are easier to tell apart from Claude's replies.

The change covers most of these messages, not all of them. A line that begins with ∷ is a warning, error or notice, but some such messages can still appear in the conversation without the mark in front of them.